Requests with more than 200k input tokens were subject to long context pricing under the Claude API terms announced on February 5, 2026. Three models could use the larger window at that point: Claude Sonnet 4.5, Claude Sonnet 4, and the newly added Claude Opus 4.6. The feature was the 1M token context window, then in beta. For Claude Opus 4.6, the beta ended and standard pricing took over on March 13, 2026.